**Briefing: the Domino Data Lab plugin in the Claude marketplace**

Domino Data Lab is a plugin listed in the Claude marketplace at claude.com/marketplace/plugins/dominodatalab. It is aimed at data science teams, and its listing promises full support for the Domino Data Lab platform in seven areas: workspaces, jobs, model deployment, experiment tracking, GenAI tracing, Spark/Ray/Dask, and app deployment.

*Local component.* One included item, Domino Server, runs on the user's own computer.

*Specialized agents.* The plugin ships three agents, each assigned to a different kind of task:

- `domino-setup` sets up new Domino projects, environments and configurations. Its tasks include starting a new project, configuring experiment tracking and setting up GenAI tracing.
- `domino-deploy` deploys applications, models and endpoints to Domino. It is meant for deploying React, Streamlit or Dash apps, publishing model APIs and configuring deployments.
- `domino-debug` debugs Domino issues, including app deployment problems, job failures, environment build errors and connectivity issues.

All three agent descriptions contain the instruction "Use PROACTIVELY" for their respective tasks.

*Distributed computing.* The Spark/Ray/Dask area matches a component named `domino-distributed-computing`, which deals with the distributed computing frameworks Apache Spark, Ray and Dask as clusters in Domino. Its topics include how to configure a cluster, on-demand clusters, how to choose between the frameworks, and PySpark usage.